A High flag is the top priority tier in the estate-and-tax-brief skill of Anthropic's Claude for Financial Advisors plugin. It covers two situations. One is an unfunded trust that holds, or is meant to hold, a meaningful share of the estate. The other is a beneficiary conflict that would actively misdirect an asset, for example an ex-spouse still on file or a minor named with no trust/UTMA wrapper. The skill treats these as the most consequential mismatches, noting that they fail silently.